`Request.Builder.params(...)` in the Anthropic Java SDK has a strict argument type. When a request is assembled for the Claude Message Batches API, the method takes a `BatchCreateParams.Request.Params` and nothing else. `MessageCreateParams`, the parameter class for Messages API calls outside a batch, is not accepted in that position.

```java
BatchCreateParams.Request.builder()
    .customId("request-1")
    .params(BatchCreateParams.Request.Params.builder()
        .model("claude-opus-5-6")
        .maxTokens(16000L)
        .addUserMessage("Summarize climate change impacts")
        .build())
    .build();
```